# Timeline: When Zoom AI Content Becomes Available to an Integration

The AI Companion Integration guide in the partner-built Zoom plugin (anthropics/knowledge-work-plugins) describes three integration patterns for AI Companion, Zoom's set of AI features. Here they are arranged along the life of a meeting.

**During the meeting.** RTMS, the SDK that streams live transcripts, needs Zoom's approval. A client connects with `client.joinMeeting({ meetingUuid, streamId, serverUrl: "wss://rtms.zoom.us" })` and subscribes with `client.on('transcript', ...)`, reading `data.speakerName` for who spoke and `data.text` for what was said. Live captions, compliance logging and AI sentiment analysis are the suggested uses. The real-time pattern calls the developer's own AI service and refreshes a dashboard:

```javascript
rtmsClient.on('transcript', async (data) => {
  const sentiment = await analyzesentiment(data.text);
  const actionItems = await extractActionItems(data.text);
  updateDashboard({ sentiment, actionItems });
});
```

**When the meeting ends.** The `meeting.ended` webhook starts the post-meeting summary pipeline. The guide warns that summaries and transcripts are not instant, so the example pauses for 60000 ms. Its comments add that processing time varies and that a webhook can replace the pause.

**After processing.** The pipeline fetches the summary by the meeting's UUID, writes it to a database and distributes it to participants.

```javascript
webhooks.on('meeting.ended', async (meeting) => {
  await delay(60000); // Processing time varies
  const summary = await getMeetingSummary(meeting.uuid);
  await saveSummaryToDatabase(summary);
  await sendSummaryToParticipants(meeting.participants, summary);
});
```

**At archive time.** The compliance archival pattern uses `Promise.all` to request the summary, the transcript and the AI Companion conversation archives at once. It saves them to a compliance store with the meeting ID and a timestamp named `archivedAt`.